A new self-hosted Claude Managed Agents server pod on Kubernetes won't start while its model gateway key is missing, so add the key ahead of `helm install` or `helm upgrade`. With `env: { var: LLM_GATEWAY_KEY }` under `inference.credentials`, the entry must be called `LLM_GATEWAY_KEY`. Build such names from capital letters, digits and underscores, and avoid ones like `HTTPS_PROXY` that the chart or server already uses for another purpose, since the chart rejects them. The entry goes in the `cma-server-upstream` Secret, which is named differently under `earlierNames: true` in the server values file.